**From 1 to 10,000 results per search**

A single tool search in the Claude API can be held to one matching tool or opened up to 10,000, and five is the ceiling when nothing is specified. Claude 4.5 and later models choose the number themselves, as an optional integer in the search input. With `{"pattern": "weather", "limit": 10}`, for instance, a regex search hands back no more than ten tools. The field that sets this cap is `limit`.